A DevOps engineer's build keeps failing even though his plugin's test cases look good, with the lowest scoring 0.9. He is about to write a script that parses the scores and overrides the failure.

The cause is the pass mark of `claude plugin eval`, the Claude Code command (v2.1.269 or later) that scores a plugin against test cases. Its `--threshold <0..1>` option defaults to `1.0`. A case passes when its with-arm score, meaning the score of the runs with the plugin loaded, is at least the threshold, and a single case below it makes the command exit 1. At the default, 0.9 is a failure.

If the team accepts a lower bar, he sets it directly:

```bash
claude plugin eval . --threshold 0.8
```

A case scoring exactly 0.8 then passes.